**Joining a Zoom session with options but without a password**

In `@zoom/videosdk-react`, the options object is the sixth argument of `useSession`, after the optional session password and the optional idle timeout. A component that sets options while skipping those two values passes `undefined` in both positions:

```tsx
useSession(topic, token, userName, undefined, undefined, { disableVideo: false, disableAudio: false })
```

The session then has no password supplied and keeps the default idle timeout. The values `topic`, `token` and `userName` arrive as string props. This call opens the `VideoCall` component, the complete example in the React hooks reference of the Zoom plugin at partner-built/zoom-plugin in anthropics/knowledge-work-plugins.